**Q: After updating Claude Code, my Java tools can't reach the network when they run in the sandbox. Where do I start?**

Start with the sandbox runtime package. Claude Code 2.1.345, dated December 10, 2026, changed the sandbox to look for `@anthropic-ai/sandbox-runtime` on your PATH, and its release notes named Java tools losing the network as a possible symptom. The remedy those notes gave is to reinstall `@anthropic-ai/sandbox-runtime`, adding this option to the install command:

```
--prefix ~/.npm-global
```

Once the package is reinstalled with that prefix, try the Java tools in the sandbox again.